A finance analyst at a furniture retailer keeps her company's data in a Snowflake account. Some of it sits in orderly tables of sales figures, and some of it is loose text, such as supplier notes. She works with Claude every day and wants it to reach both kinds of material instead of relying on what she pastes in.

The Claude marketplace on claude.com has a listing named "Snowflake" for the Snowflake MCP server, and the listing carries an "Add to Claude" button. According to that listing, the server "can be used to securely and easily retrieve both structured and unstructured data from your Snowflake account." Her sales tables are the structured data and her supplier notes are the unstructured data, so the listing's description covers both. To set it up, she opens the Snowflake listing and chooses Add to Claude.